Advisor pairing in Claude Managed Agents (beta) is validated when the agent is saved. Two conditions apply: the advisor model must meet a minimum capability bar, and the agent's own model must not be more capable than its advisor, though equals can pair. An invalid pairing returns a 400. The valid pairs mirror the executor-advisor table of the Messages API advisor tool.